**Design note: choosing token size for a language model**

*Context.* Language models such as Claude read text as tokens, chunks of text that each have a numerical ID. The full set of unique IDs that a tokenizer can emit is its vocabulary. Token size and vocabulary size pull against each other, as three ways of splitting "The tokenizer rocks." show.

| Approach | Tokens | Consequence |
|---|---|---|
| One per character | 20 | Slow and expensive to process |
| One per word | 4 | A huge vocabulary is needed to cover niche words like "tokenizer" |
| One per word or subword | 5 | Fewer specialized words have to be in the vocabulary |

*The common choice.* Most public tokenizers aim for the third row. The sentence becomes `[The] [ token] [izer] [ rocks] [.]`, with the rare word assembled from two pieces, so it needs no entry of its own. This is not a settled optimum: the ideal sizes remain a matter of exploration and research.

*A permanent decision.* The vocabulary is baked into the model and cannot be altered once the model is trained. A model learns what ID 4062 means and never learns the word "quick" as such, which is why it is described as "locked to a tokenizer."

*What the IDs do not provide.* Numbering carries no meaning. IDs 9906 and 9907 simply sit next to each other in the list and are unrelated. Similarity of meaning has to come from embeddings, the multi-dimensional scores a model assigns to each token.